**Amazon Q in Connect: The Problem It Was Built to Address**

Amazon Q in Connect is the AI-driven customer service assistant of Amazon Connect, and it is powered by Claude. Two groups use it. Customer service agents rely on it for real-time support while they resolve complex issues, and end-customers, the people contacting a business for help, use it for immediate self-service across voice and digital channels.

These two audiences match two challenges in customer service. The first is helping agents handle complex support requests efficiently without a drop in quality. The second is giving end-customers immediate answers without long wait times. Anthropic's case study on the product describes support teams under mounting pressure: agents spend significant time searching through documentation and disparate applications, and customers wait for answers while they do.

Self-service was not new to Amazon Connect. Jack Hutton, Principal Product Manager for Amazon Q in Connect, said: "Amazon Connect has always had self-service solutions. Since day one, we've aimed to integrate AI to improve both the agent and customer experience with faster resolutions, avoiding unnecessary escalations, and resolving issues on the first contact."

The case study explains why the team looked for something more. Traditional AI works well for certain scenarios, it says, but more complex interactions that involve language nuances and ambiguous questions can benefit from more sophisticated AI capabilities. The team therefore needed a more sophisticated solution, one that could both assist agents and serve customers directly.